**Quick rule for picking between MCP tools, resources and prompts?**

Start from what you need, and match it to one of the three Model Context Protocol (MCP) primitives:

- To extend Claude's capabilities, use tools, which are functions the model decides to call.
- To get data for your app's UI or for conversation context, use resources, which your application code fetches.
- To offer predefined workflows to users, use prompts, which people trigger through buttons, menus or slash commands.

As an example, JavaScript execution for calculations points to a tool, autocomplete suggestions point to a resource, and a conversation starter points to a prompt. Treat these as high-level guidelines for finding the approach that fits your specific needs.